An owner who wants more or fewer than five leads on a call list, or wants the list for a day other than today, can change both in Anthropic's Small Business plugin. The number of leads is set with `--n`, which accepts values from 1 to 10 and falls back to `5`. The target day is set with `--date`, written as `YYYY-MM-DD` and falling back to today. Both are optional arguments of the `call-list` skill.